**Is "meeting-prep" a fine name for a skill I'm sharing company-wide in Cowork?**

It's too generic. A name like "meeting-prep" may collide with several other meeting-prep skills across your organization's plugins directory. A specific name such as "sales-customer-renewal-prep" won't collide that way.

The advice covers both skills and plugins that you share in Claude Cowork: name them specifically. The example shows what that looks like, since "sales-customer-renewal-prep" says which team the skill serves and which kind of preparation it handles, whereas "meeting-prep" could describe work from almost any department. Specific naming is one of the recommended habits for keeping shared plugins healthy over time.